Session transcripts in the Claude Managed Agents beta stay in place until you delete them, because a session is a stateful resource. As for data retention eligibility, only self-hosted Managed Agents under Legacy ZDR qualifies. Outside that self-hosted case, the product falls outside Zero Data Retention, the arrangement abbreviated as ZDR.